**My requests never mention thinking, so changing the model ID from Claude Haiku 4.5 to Claude Sonnet 5.6 keeps it off, right?**

No, the meaning of a missing field changes. With Claude Haiku 4.5, Claude Sonnet 4.6, Claude Sonnet 4.5, and Claude Sonnet 4, a Messages API request without `thinking` (`Thinking` in the C# and Go SDKs) runs with no thinking. Send that same request to Claude Sonnet 5.6 and it runs with thinking enabled, and no error alerts you to the difference. Thinking takes time, consumes output tokens, and counts toward `max_tokens`, and a response can open with `thinking` blocks. Start with `output_config={"effort": "low"}`, give `max_tokens` more room, and read content blocks by their `type`.